Subagents split a Claude API task into independent pieces. Each one is a separate request with a context of its own, and it reports back only its finding. When they run concurrently, the task's wait equals that of the slowest piece instead of the total of all pieces. The speed can come with added cost for two reasons: every subagent reads its own context, and requests sent at the same moment do not share a prompt cache.